**Q: Could we start with an RSA key for Claude CMEK now and upgrade it to AES next quarter?**

Don't count on that upgrade. Moving an existing Azure Key Vault key to AES isn't currently supported for Claude's customer-managed encryption keys (CMEK), and you shouldn't add an AES version to an RSA key that is already used for CMEK.

Since your key doesn't exist yet, this is the moment to choose. Anthropic strongly recommends 256-bit AES for every new key, created with `--kty oct-HSM --size 256`. AES requires a Premium vault, so check the SKU first. RSA keys are supported as well, at 3072-bit or larger, but an RSA key in use can't currently be converted to AES later.